**The `type_` argument in Go union constructors**

`type_` was the argument through which certain union constructors in the Claude Go SDK received a single-member enum value. In v2 (Claude API version `2026-10-21`) five beta constructors stop taking it:

- `BetaManagedAgentsEventParamsOfUserToolConfirmation`
- `BetaManagedAgentsEventParamsOfUserDefineOutcome`
- `BetaManagedAgentsDeploymentInitialEventParamsOfUserDefineOutcome`
- `BetaManagedAgentsMultiagentRosterEntryParamsOfBetaManagedAgentsAgents`
- `BetaManagedAgentsMultiagentRosterEntryParamsOfBetaManagedAgentsAdvisors`

The two roster entry constructors are also renamed in the latest Go SDK version, where they end in `Agent` and `Advisor` with no final `s`.